Error handling for a member removal in the Claude API has to cover two kinds of failure. One kind is the set of general HTTP errors, which any method can return. The other is the set of codes specific to the Remove User endpoint, `DELETE /v1/organizations/users/{user_id}`. To find which specific code occurred, the client reads the response body at `error.details.error_code`.